Before a capability becomes part of the standard Claude API, an application can opt in to it by naming it on the request. An application that wants Claude to summarize a conversation at a moment it picks, for instance, sends `compact-2026-09-04` along with the `compaction` parameter, and so uses the on-demand compaction beta of the Messages API. That value is a beta header, the Claude Platform mechanism for reaching experimental features and new model capabilities early.